Sofia has a list of forty team rules and must decide where each goes so that Claude Code and her teammates pick them up. Some concern commits, and others concern only database code.

A common layout uses two levels of CLAUDE.md instruction files. The root `CLAUDE.md` holds what applies everywhere, such as coding standards and commit conventions:

```markdown
Prefix commit subjects with the package name, for example `api: add rate limiting`.
```

Conventions specific to an area's stack go in that subdirectory's file, such as `packages/api/CLAUDE.md`:

```markdown
Never edit a migration after it has merged. Add a new migration instead.
```

A monorepo gets one such file per package. A large single tree gets one per subsystem, such as `src/db/` or `src/api/`. Sofia commits the files to the repository so that teammates inherit them, and each directory's owner typically maintains its file.